**When is the longer cache lifetime in Claude prompt caching actually worth paying for?**

The 1-hour cache fits prompts that are likely to be reused less often than every 5 minutes but more often than every hour. In that range, the default 5-minute entry would expire between uses, while a 1-hour entry would still be available.

Two situations are typical. One is an agentic side-agent whose work takes longer than 5 minutes. The other is a long chat conversation that you store when you generally expect the user might not reply within the next 5 minutes.

To request it in the Claude Messages API, add a `ttl` (time to live) to `cache_control`:

```json
"cache_control": {
  "type": "ephemeral",
  "ttl": "1h"
}
```